Notion, the collaborative AI workspace, runs what product manager Eric Liu called "a whole marketplace of skills" within its product. It also lets users bring in their own skills for their own Claude agent. Skills, as Liu described them to Anthropic, capture how an agent should do something. The Claude agents that use them are part of External Agents, which Notion built on Claude Managed Agents.